**We pinned `@anthropic-ai/sdk` a while back and it works fine. Any reason to upgrade before using the tool runner with Claude Managed Agents?**

Yes: an older session tool runner can run a custom tool call that was denied. The runner, created in TypeScript with `client.beta.sessions.events.toolRunner`, is meant to execute only allowed custom tool calls and send their results. Your own event loop handles paused calls by sending a `user.tool_confirmation` with `result: "allow"` or `result: "deny"`. On an older SDK, a denial may not keep the tool's code from executing.

Use the latest version of `@anthropic-ai/sdk` whenever you rely on the session tool runner. An integration that appears to work on the pinned version can still have this problem if it hasn't yet hit a denied call.